# Design note: sandbox egress values on a cluster where Amazon VPC CNI enforces network policy

**Context.** Our self-hosted Claude Managed Agents deployment runs on Kubernetes. We want sandbox traffic to pass through `cma-egress`, the proxy that inserts real secrets into agent requests. The server side is already on, and we reserved `34.118.224.53`, a free IPv4 address in the cluster's Service range, for the gateway.

**Decision.** In `cma-values.yaml`, `egress.mode` becomes `gateway`, and a `gateway` block goes under `egress`. Every other `egress` value stays as it is. The two Service names come from `kubectl -n cma-server get svc`; a new install calls them `cma-server` and `cma-server-egress`.

```yaml
egress:
  mode: gateway
  gateway:
    serviceIP: 34.118.224.53
    serverService: cma-server
    serverEgressService: cma-server-egress
    apiServerCIDRs:
      - 203.0.113.10/32
```

**The API server entries.** `apiServerCIDRs` holds the cluster's API endpoint, whose addresses and port `kubectl get endpoints kubernetes -n default` prints. A port other than 443 normally calls for `egress.gateway.apiServerPort`. That rule doesn't apply to us. Where Amazon VPC CNI enforces network policy, `apiServerPort` remains `443`, and the list above needs one more entry: the `CLUSTER-IP` from `kubectl get service kubernetes -n default`, written as a `/32`.

**Rollout.**

```bash
helm upgrade cma kubernetes/chart --namespace cma -f cma-values.yaml --wait
```

Should Helm halt on a conflict over `.spec.replicas`, the operator runs `kubectl -n cma scale deployment cma-dispatcher --replicas=1` and repeats the upgrade.

**Known risk.** A pod's address is how the gateway knows which sandbox is calling, so nothing between the pod and the gateway may alter it. kube-proxy's `--masquerade-all` option is one thing that rewrites pod addresses. A `503` error on every request after rollout most likely points to this kind of rewriting.